**Python SDK, Claude Messages API: which argument takes `"high"` for effort?**

Pass it inside `output_config`, as a dictionary with an `effort` key. Effort sets how many tokens Claude spends on the response. This call asks `claude-opus-5-6` for `high` effort:

```python
client = anthropic.Anthropic()

prompt = "Should a team of 6 engineers split a monolith into microservices?"

response = client.messages.create(
    model="claude-opus-5-6",
    max_tokens=16000,
    output_config={"effort": "high"},
    messages=[{"role": "user", "content": prompt}],
)
```

To try another level, change only the string in `output_config={"effort": ...}` and leave the rest of the request alone. The levels are `low`, `medium`, `high`, `xhigh` and `max`, but they differ by model, so confirm that your model has the level you name.